Before approving a new tool for her team, an engineering manager named Hana asks where its answers come from. Her developers want to check open-source packages from inside Claude Code, and she wants to know what the tool talks to and whose data sits behind it.

With the Sonatype Guide plugin, the answer is Sonatype itself. The plugin connects to Sonatype's hosted MCP server. MCP is the means by which the plugin links Claude Code to Sonatype's software supply chain intelligence platform. That hosted server provides access to Sonatype's component database, which the plugin's listing describes as comprehensive.

Hana can therefore tell her team that installing Sonatype Guide gives Claude Code a route to Sonatype's component data through the hosted server. Access is authenticated with an API token from guide.sonatype.com, so the token is part of the setup.